Uploads to `/v1/files`, the endpoint of Claude Platform's Files API, fall outside zero data retention (ZDR). The Files API follows a create-once, use-many-times approach: it stores a file, returns a `file_id`, and lets later requests refer to that identifier. Its ZDR status is "Not eligible", and a stored file stays until it is explicitly deleted or reaches its configured expiration. Anyone who needs ZDR should treat Files API uploads as not covered.